**A customer asks where their order is and also wants a refund if it's lost. With Anthropic's example routing prompt, will Claude hand back two labels?**

The prompt instructs Claude to give one. It says: "A request may have ONLY ONE applicable intent. Only include the intent that is most applicable to the request." An intent here is the category describing what the customer wants, and the example permits three:

```text
<intents>
<intent>Support, Feedback, Complaint</intent>
<intent>Order Tracking</intent>
<intent>Refund/Exchange</intent>
</intents>
```

Your ticket touches both `Order Tracking` and `Refund/Exchange`, so Claude is asked to pick whichever applies most. Note that `Support, Feedback, Complaint` counts as a single intent despite the commas, and `Refund/Exchange` is likewise one label.